**Q: Is there anything I can add to Claude that helps with finding a holiday cottage in the UK?**

Yes. The Claude marketplace lists a plugin called Cottages, whose tagline is "Discover UK holiday cottages." Its page is at claude.com/marketplace/plugins/cottages, and it has an "Add to Claude" link that opens in a new tab. A plugin in this sense is an add-on that gives Claude extra tools. The Cottages listing describes it as a way to find cottages in the UK, so its stated scope is British holiday properties.